For contacts a user already has, the Lusha plugin for Claude can draft personalized B2B messages: Email 1, an optional Email 2 and Email 3, and copy for LinkedIn. The drafts draw on Lusha buying signals together with a positioning brief from `outreach-research`, the plugin's component for describing a company's offer, personas, proof and competitors. The drafting itself is done by `outreach-sequence`.